**Process state in anthropic-sdk-ruby tests**

Because test classes in anthropic-sdk-ruby run in parallel by default, a hand-written class that changes process state (WebMock, `ENV` or similar) uses `extend Minitest::Serial`. Alongside that it has `include WebMock::API`, `enable!` in `before_all`, `disable!` in `after_all` and `reset!` in `teardown`, and it puts back any `ENV` value it altered. Copying the handful of `i_suck_and_my_tests_are_order_dependent!` classes is discouraged, since CLAUDE.md counts them as debt. Parallel execution comes from `parallelize_me!`, and the demand that each test make an assertion comes from `prove_it!`; both are switched on in `test_helper.rb`.